**Telling unavailable results from a plugin worth flagging**

A nightly inventory on the Claude Enterprise Plugins API should separate a run where scan results might be unavailable from a case tied to one plugin. When all scanned plugins in a response share the reading, leave out the `content_scan` tests for them that run and do not record a changed scan. When a plugin shows it while others do not, or repeats it across several consecutive runs, flag that plugin for review. The reading is `scan_unavailable`.